**Distributing a service to other developers with MCP**

Suppose a team runs a service and wants other developers to be able to use it through the Model Context Protocol (MCP). The component that fits this goal is an MCP server. Distribution to other developers is the reason to choose the server role, whereas an MCP client serves the opposite purpose of connecting to servers that third parties already provide.